# Worked example: arriving at 32 test settings

The final experiment in the Claude Cookbook's latency optimization guide (November 2, 2026) looked for the fastest Claude API configuration that kept an example agent at or above 95% accuracy, for a phone line and a chat agent.

**Step 1: list the uncertain levers.** Five qualified. Prefetch had shortened tasks on the baseline while delaying the first token. Bigger pages had also shortened tasks but had no measurement beyond the baseline. Smaller models produced text faster yet sometimes produced more of it. Lower effort saved time, with an accuracy penalty that depended on the model. Fast mode made Opus 5.5 much faster and doubled its price.

**Step 2: leave out levers that had nothing to act on or already failed.** Per-turn effort was excluded since every task was a single job of uniform difficulty. Sonnet 5.5's `between_tools`, which skips an up-front think, had none to skip because replies began with a lookup. A prompt asking for no commentary was pointless for an agent that wrote almost nothing between tool calls. Turning thinking off missed the accuracy bar at each effort level.

**Step 3: prune model settings.** Opus 5.5 at standard speed was too slow for both products. Haiku 5.5 at low effort scored 90.4%, too far under 95% for a loop change to close the gap.

**Step 4: count.**

| Model | Efforts | Settings |
|---|---|---|
| Haiku 5.5 | medium, high | 2 |
| Sonnet 5.5 | every effort | 3 |
| Opus 5.5 with fast mode | every effort | 3 |

Prefetch and bigger pages, each on or off, give four loop variants. Eight model settings times four variants makes 32 settings, and each ran on all 154 tasks for three rounds.